**`--nested-model-access` on a self-hosted runner after 2.1.348**

*Question:* We run Claude Code's self-hosted runner with `--nested-model-access` under server-managed settings. After upgrading, nested model access is gone. Misconfiguration on our side?

*Answer:* Your configuration may be fine, because this matches a breaking change in Claude Code 2.1.348, released December 15, 2026. That version changed the self-hosted runner's `--nested-model-access` to work as it did in 2.1.346. Under that behavior there is no nested model access in two situations: under server-managed settings, or under Anthropic-managed git. Your runner falls into the first one. Anyone upgrading a runner that uses either server-managed settings or Anthropic-managed git should expect the same result.